**Returning a POJO as a tool result to Claude, Java SDK. How?**

Use `contentAsJson(Object)` on `BetaToolResultBlockParam.Builder`, part of the beta Messages classes in the Anthropic Java SDK. It takes the object your tool produced. Set `toolUseId` to the ID of the call you're answering, then wrap the finished block with `BetaContentBlockParam.ofToolResult(...)` so it can go into a message.

```java
BetaContentBlockParam resultBlock = BetaContentBlockParam.ofToolResult(
    BetaToolResultBlockParam.builder()
        .toolUseId(toolUseBlock.id())
        .contentAsJson(result)
        .build());
```

In this snippet, `toolUseBlock` is the `BetaToolUseBlock` from Claude's response, meaning its request to run a tool. The variable `result` is whatever your code returned, such as a `Weather` object with a public `temperature` field. Build one of these blocks for each tool call in the response.